A bike-rental app keeps separate staging and production Workspaces in the Claude Console. Its monitoring script runs in staging and reports that last night's bulk job, which summarized rider feedback, does not exist. The production service insists that it submitted the job.

Both are right. Jobs sent to the Message Batches API, which processes Messages requests asynchronously, are scoped to a Workspace in the Claude Console. A request can view all batches, and their results, that were created within the Workspace where that request runs. The feedback batch was created in production, so it falls outside what the staging script sees.

Running the monitoring requests in the production Workspace solves the problem. From there the script sees every batch created in that Workspace along with its results, including batches that other services submitted.